The Safety Case file doubles as a status record in Enterprise Frontier Safeguards (beta). Anthropic first writes this JSON file to your Case bucket, under `review-cases/` on Amazon S3, to ask your team to investigate a set of messages. Your team answers with a response file that reports its findings. When Anthropic reads a response that is valid, it writes the Safety Case file again, this time with `status.type` set to `closed`. Fetch the file fresh from the bucket to see the updated value.